**Translating a whole TV season in one batch request**

A subtitle localization shop, working in Go, submits batch requests that each return a full season of translated dialogue. On Claude Sonnet 5.5 it sent the `output-300k-2026-03-24` beta header and set a very large `MaxTokens`. After the model changed to `claude-sonnet-5-6`, those requests began returning errors.

Extended batch output isn't available on Claude Sonnet 5.6. The beta header raises the output limit for batch requests on Claude Sonnet 5.5, but Claude Sonnet 5.6 ignores it. A request whose `max_tokens` exceeds the standard limit therefore returns an error, whether or not the header is present.

The shop has to keep each batch request's output within the standard limit, for example by translating one episode per request. The field to lower is `MaxTokens` in Go and C#, `maxTokens` in Java and PHP, and `max_tokens` elsewhere.